**Q: I inherited a project on Agent SDK 0.2.x (TypeScript) that uses the `unstable_v2_` functions. In what order do I save a chat, shut it down and reopen it later?**

Create the session, send a message, capture the ID while you read the stream, and close the session. Later, pass the stored ID to `unstable_v2_resumeSession`:

```typescript
import {
  unstable_v2_createSession,
  unstable_v2_resumeSession
} from "@anthropic-ai/claude-agent-sdk";

const session = unstable_v2_createSession({
  model: "claude-opus-4-7"
});

await session.send("Remember this number: 42");

let sessionId: string | undefined;
for await (const msg of session.stream()) {
  sessionId = msg.session_id;
}
session.close();

// Later
await using resumedSession = unstable_v2_resumeSession(sessionId!, {
  model: "claude-opus-4-7"
});
```

These functions are part of the experimental V2 session API, which is no longer supported. The sequence runs on 0.2.x, but TypeScript Agent SDK 0.3.142 removes both functions, so an upgrade means moving to `query()` with `options.resume`.